**Learning why Anthropic sent a spawn-runner request**

Values such as `resumed` or `runner_lost` tell a self-hosted runner's spawn-runner hook why Anthropic sent a request. The orchestrator's hook environment gained this information in the Claude Code release of November 4, 2026, version 2.1.318. A hook script has to allow for the value being absent, because nothing is set if no reason came with the request. The environment variable to read is `CLAUDE_RUNNER_SPAWN_REASON`.